**Q: Picked "Your own CA" for our Claude Enterprise MCP tunnel. What's stricter about it?**

Two certificate authority (CA) requirements apply specifically to the "Your own CA" certificate option.

The first concerns the key. It must be ECDSA, with RSA excluded, and it must have no passphrase.

The second concerns remaining lifetime. Being inside the validity period is required of any tunnel CA, but this option also requires that more than 90 days remain. A root with exactly 90 days left does not qualify.

These come on top of the requirements shared by both options, such as being a private, self-signed root dedicated to the tunnel and using the named curve P-256, P-384, or P-521 for an ECDSA key.